Sprint planning at a climbing-gym software company includes one vague ticket: "Upgrade the membership bot to Claude Haiku 5.5 and adopt whatever is new." The engineer needs to split it into real work.

Relative to Claude Haiku 4.5, four items are new:

- **Adaptive thinking and effort.** Setting `effort` is optional; it trades response quality against speed and cost.
- **Larger context window and output.** No action. Existing `max_tokens` values stay valid, though thinking tokens count toward them, and long prompts are billed at higher prices.
- **Browser use tool.** No action.
- **Safety classifiers that can decline a request.** The client must handle `stop_reason: "refusal"`, since server-side fallback isn't available, and prompt instructions asking the model to write its reasoning should be removed.

Among the new items, only the classifiers need client changes. Breaking changes, such as `budget_tokens` returning an error, belong on separate tickets.